Wen, a product manager who has just joined a startup, is browsing the Claude plugin marketplace and sees an entry for a tool that the engineers mention often. He has never used it and wants to know what kind of product it is and whom it is meant for. The marketplace listing for the Linear plugin gives a short answer. It calls Linear a "modern issue tracker" and refers to its "fast, streamlined interface designed for product teams." Those descriptions are the listing's own wording. An issue tracker is where a team files bugs, follows feature requests and records statuses. The listing also says that the plugin, which connects Claude Code to Linear, integrates with that interface.